Write-spec, the spec-writing skill in Anthropic's product-management plugin, lists five signs of scope creep, the growth of a project beyond what its spec set out. Requirements keep getting added after the spec is approved. "Small" additions accumulate into a significantly larger project. The team builds features no user asked for ("while we're at it..."). The launch date keeps moving without explicit re-scoping. Stakeholders add requirements without removing anything.